**Wildcard `allow` in `toolPolicy` for GitHub**

A `"*"` or wildcard `allow` in `toolPolicy` does not reach every tool of the GitHub connector in Claude Desktop on 3P (third-party). Seven tools stay outside it: `merge_pull_request`, `push_files`, `create_or_update_file`, `delete_file`, `actions_run_trigger`, `pull_request_review_write` and `delete_repository`. An `allow` that gives the tool's name does cover them, provided that MDM (device management), a server that MDM names, or the Admin Console sets it.